`run_loop()` drives the conversation in Anthropic's Python async tool loop tutorial for the Claude Messages API, where slow tools run in the background. The program starts it in a `try` block and pairs it with `end_running_calls()` under `finally`:

```python
try:
    run_loop()
finally:
    end_running_calls()
```

With this arrangement, calls that are still running get ended no matter how the loop stops. A normal return, a failed API request and an error raised during a wait all lead to the same cleanup function.